**Our logs capture IDs from Claude Managed Agents, and I've been treating anything starting with `mem` as an editable memory. Some begin `memver_`, though. Same thing?**

They name different objects. A `mem_...` ID is a memory, a text document in a memory store that UpdateMemory can change. A `memver_...` ID is a memory version: an immutable snapshot recorded for each mutation in the store.

Versions exist so that you can audit how memory changed and roll changes back. You browse them with ListMemoryVersions and read one in full with GetMemoryVersion, both under `/v1/memory_stores/{memory_store_id}/memory_versions`. Have your log parser test for the `memver_` prefix separately. Memory stores are in beta, and their endpoints use the `agent-memory-2026-07-22` beta header.